**We'd like the smallest possible storage setup for Enterprise Frontier Safeguards on Claude Platform. Once the bucket exists, does every kind of data have to flow into it?**

No. On Claude Platform, Enterprise Frontier Safeguards (in beta) makes the customer-owned bucket compulsory for a single category: Sealed Safety Data, meaning prompts, responses, and model reasoning encrypted in Anthropic's format. Transcripts, which are readable copies of a prompt and response, and Safety Cases, which your team reviews, are up to you. You can send them to your bucket or not. That flexibility is specific to Claude Platform. Claude Platform on AWS and Claude Models on Google Cloud (Anthropic managed) require your bucket for Transcripts and Safety Cases as well.